Fatoumata, a freelance web designer, notices two differences after updating Claude Code. Opening the agents view inside a client's freshly downloaded folder now brings up a question about trusting it. And when she sends a photo of a whiteboard sketch from her phone, the extra file-reading step that she used to see is gone.

Both changes came with Claude Code 2.1.225. The release added a workspace trust prompt for untrusted directories to this command:

```bash
claude agents
```

The prompt matches the behavior of `claude`, so both commands ask about a directory that is not yet trusted.

The second change concerns Remote Control, which lets the Claude app connect to a Claude Code session. Photos attached from the Claude app are now shown to Claude directly, instead of being read from disk with a separate tool call.